**The /mnt/memory/ mount in Claude Managed Agents**

`/mnt/memory/{store-name}` is the directory where a memory store appears inside a Claude Managed Agents environment, the container in which the agent runs. The directory shows up when the store is attached to a session. A memory store is a named container for text files, and Claude reads and writes those files with its standard file tools. A store named "Shopper Preferences", for example, is mounted at `/mnt/memory/shopper-preferences`. Memory stores are in public beta as part of Claude Managed Agents, and their API may change before general availability.